Henrik is assembling a retrieval system so that Claude can answer questions from his company's engineering material. He needs an embedding model, which turns text into vectors that a vector database can search, and he is looking at Voyage AI's options.

One recommendation appeared in the evaluation of the Claude Cookbook guide on retrieval augmented generation (RAG), published July 2, 2024. A reference answer there recommended Voyage AI's `voyage-code-2`. According to Voyage AI, that model performs 17% better than alternatives, and the same answer said it achieves state-of-the-art results on general-purpose corpora. The 17% figure is Voyage AI's own claim.

The guide generates embeddings with the `voyageai` Python library and talks to Claude with `anthropic`, and it requires API keys from both Voyage AI and Anthropic:

```
%pip install anthropic
%pip install voyageai
```